**The /compact command in Claude Code**

`/compact` is the Claude Code command that summarizes the conversation, makes that summary the new context, and deletes the old messages. The result is a freed-up context window, so Claude can keep going on a long task.

```
/compact
```

Compaction carries a risk: something important may be left out of the summary, and Claude can then drift off course. Adding instructions after the command tells Claude how to summarize.